**What goes in the Authorization header when I list compliance review notices via claude.googleapis.com?**

Use an access token printed by gcloud, Google Cloud's command-line tool. On Google Cloud (Anthropic managed), the documented request for List Review Notices, the beta endpoint ending in `/v1/compliance/review/notices` that returns Anthropic's compliance review notices, authenticates with this line:

```bash
-H "Authorization: Bearer $(gcloud auth application-default print-access-token)"
```

The shell runs `gcloud auth application-default print-access-token` first and places its output after the word `Bearer`. Keep the double quotes, because they let the shell perform that substitution. The header has the same form as in the `api.anthropic.com` example, but the value differs: that example sends `$ANTHROPIC_API_KEY`, and the Google Cloud example sends the gcloud token.